A Claude Science animation in Claude sometimes opens as text instead of in its interactive viewer. When this happens in the user's own chat, the fix is to reload the page. The device matters too: interactive viewers are explored on a computer, while a phone or tablet shows a picture of the result or its text.